**Reviewing business rules card by card**

To check a legacy system's business rules one at a time, a reviewer using the code-modernization plugin for Claude Code can page through cards displayed in the band above the prompt. A card presents the rule with its citation, Given / When / Then, the suspected defect and the question for a subject-matter expert (SME), plus the verdict and reviewer's note after a verdict exists. This review deck is part of the plugin's early-access pane and is opened with:

```
/modernize-review-pane [flagged|p0|all] [filter]
```